A podcast platform runs a nightly job that has Claude write show notes for every new episode. As the catalog grows, the job starts bumping into a ceiling on how fast it can send requests. The developer needs to know whose ceiling it is, because the calls go through a Google Cloud project.

That ceiling is a rate limit, and its owner depends on the offering in use. Anthropic manages rate limits for Claude Models on Google Cloud (Anthropic managed). Google Cloud manages them for Claude Models on Google Cloud (Google managed).

The request host reveals which case applies. Calls to `claude.googleapis.com` belong to the Anthropic managed offering, so Anthropic controls the limits even though Google Cloud credentials sign in and the charges reach the Google Cloud bill. Calls to an Agent Platform host such as `aiplatform.googleapis.com` belong to the Google managed offering, with limits run by Google Cloud.